Noor reviews new software for a logistics company and prefers seeing traffic herself. She noticed that signing in to Claude for PowerPoint bounces the browser through an Anthropic address, and she wants to see exactly what rides along.

A network capture on a test machine answers that for the Claude Office add-ins. She records each sign-in flow and reads the query string of the redirect:

- Google sign-in for Vertex AI: `pivot.claude.ai/auth/callback` with `code` and `state`
- Microsoft admin consent: `pivot.claude.ai/auth/callback` with `admin_consent` and `tenant`
- MCP connector authorization: `pivot.claude.ai/auth/gateway-callback` with `code` and `state`

Here `code` is a one-time authorization code, and `state` is a random value the add-in generated before sign-in began. An `access_token` parameter appears in none of these redirects.